**Q: Who actually gets to set spending caps in Claude Enterprise? Is it a different person for the company cap than for team or per-person caps?**

The same two roles handle all of them: the Primary Owner and Owners. Claude Enterprise has three levels of spend limit, namely the organization level for the entire org, the group level for groups set up with role-based access controls (RBAC), and the individual level for a specific user. A Primary Owner or an Owner sets the limit at each one.

So a request for a higher personal or group budget goes to someone holding one of those roles. Whatever they set for a group or a person, the limits cascade, and no user can go beyond the organization-level limit.